**Should an error end a Ruby Managed Agents event loop?**

No. Work in a Claude Managed Agents session can remain open after an error is reported, so a Ruby program records the message and keeps streaming. Safe navigation plus a fallback of `"unknown"` covers a missing message. Termination of the session is different and does justify leaving the loop. The error arrives as `:"session.error"`, and the termination as `:"session.status_terminated"`.

```ruby
# stream comes from client.beta.sessions.events.stream_events(session.id)
stream.each do |event|
  break if event.type == :"session.status_terminated"
  puts(event.error&.message || "unknown") if event.type == :"session.error"
end
```